**Design note: answering custom tool calls from subagents in Claude Managed Agents**

This note covers a client for a multiagent session in Claude Managed Agents (beta), where subagents call custom tools and the client supplies the results. Each subagent has its own session thread, and the session-level event stream is the primary thread.

**Trigger on the call, not on session idleness.** The status of a session aggregates all of its threads, and the session becomes `idle` only once none of them is `running`. If one subagent calls a custom tool while another is still working, `session.status_idle` may come long after the call. The client has no need to wait for it. The subagent's `agent.custom_tool_use` event is cross-posted to the primary thread, and the client can act on the outcome of each call as soon as that event shows up.

**Leave routing to the server.** The client posts `user.custom_tool_result` with the `custom_tool_use_id` of the call. A permission request is answered in the same way with `user.tool_confirmation` and `tool_use_id`. In both cases the server works out which thread the response belongs to and sends it there.

**Deduplicate on the call's ID.** A client that reads both the primary stream and a subagent's stream can see its own response twice, and the two copies can carry different `id` values. A log keyed on `id` would record them as separate responses. The correct key is the pair of `type` and `custom_tool_use_id`, or `type` and `tool_use_id` for confirmations. In the C# and Go SDKs these fields are `Type`, `CustomToolUseID`, `ToolUseID`, and `ID`.